After reading `authorization_servers` from an MCP server's protected resource metadata, Claude fetches an RFC 8414 document describing the authorization server. The lazy-authentication example for Claude connectors (Express, TypeScript) fills it with nine fields. They advertise the `profile` and `orders:read` scopes, the `code` response type, two grant types, `S256` code challenges, `none` for token endpoint authentication, and Client ID Metadata Document support:

```ts
return {
  issuer: BASE_URL,
  authorization_endpoint: `${BASE_URL}/authorize`,
  token_endpoint: `${BASE_URL}/token`,
  scopes_supported: ["profile", "orders:read"],
  response_types_supported: ["code"],
  grant_types_supported: ["authorization_code", "refresh_token"],
  token_endpoint_auth_methods_supported: ["none"],
  code_challenge_methods_supported: ["S256"],
  client_id_metadata_document_supported: true,
};
```

The function that returns this object is `authorizationServerMetadata()`.